During a retrospective, a senior developer at a travel booking startup objects that counting merged changes says little about whether the team is doing good work. His manager wants to know how to answer him before adopting a dashboard built partly on that count.

Anthropic addressed this objection when it launched contribution metrics for Claude Code on January 29, 2026. The metrics track pull requests (proposed code changes) and committed code made with Claude Code's help. Anthropic acknowledged that pull requests alone are "an incomplete measure of developer velocity." It added that it has found them to be a close proxy for what engineering teams care about: shipping features, fixing bugs, and delighting users faster.

The manager can agree with the developer that the count is incomplete, and explain that Anthropic treats it as a proxy based on its own experience, not as a full measure.